An allowed host, in a Claude Managed Agents (beta) environment, is a host that the sandbox's network settings let it reach, and the permission covers every operation. The sandbox can send such a host any request, with whatever credential the command supplies. Downloads, `git push` and publishing a package all qualify. Go's module services are the one exception: `proxy.golang.org` and similar hosts accept only some `GET` and `HEAD` requests from a sandbox on `limited` networking.